The batch job of a seed-catalog publisher starts from a Claude API client built on a saved profile, then derives a second client for a partner's key. The developer wonders whether the profile's address and headers follow along.

In the Python `anthropic` SDK v2 (API version `2026-10-21`) they don't. A credential given to `copy()` or `with_options()` replaces the client's existing one, no matter which kind either of them is:

```python
partner_client = client.with_options(api_key=other_key)
```

A base URL and headers that came from the old credential's config or profile are dropped with it, and those of the new credential are used. The exception is a base URL that the code itself passed, which stays. Each call may carry at most one credential; two or more raise `ValueError`.